**My rule of thumb is 750k words per million tokens. Can I size documents for Claude Opus 5 that way?**

That estimate is out of date for Claude Opus 5. About 750k words per 1M tokens describes models released before Claude Opus 4.7. The current Claude tokenizer arrived with Claude Opus 4.7, and on it 1M tokens corresponds to roughly 555k words, or about 2.5M Unicode characters. A 700k-word collection would seem to fit a 1M-token context window under your old rule, but on the current tokenizer it would exceed it. Size inputs for Claude Opus 5 with the 555k-word or 2.5M-character figure, and remember that both are approximations.